A 529 `overloaded_error` in Claude API on-demand compaction (beta `compact-2026-09-04`), with `error.details.error_code` set to `compaction_unavailable`, marks a transient server problem. It can occur while a summary block is being produced or while one you sent back is being read, and the fix is to retry. The 400 errors differ: most have a message saying what to remove or resend, and some add an `error.details.error_code` starting with `compaction_`. Parameter errors, such as a field that can't be combined with `compaction`, carry the message only.